Two fallbacks exist when a Claude model cannot accept a system instruction appended to `messages` partway through a conversation: use the top-level `system` field, or move to a model that can. The migration targets are `claude-opus-4-8`, `claude-haiku-5-5`, `claude-sonnet-5-5`, `claude-sonnet-5-6`, `claude-opus-5`, `claude-opus-5-5`, `claude-opus-5-6`, `claude-mythos-5`, `claude-fable-5`, `claude-mythos-5-1`, `claude-fable-5-1`, `claude-mythos-5-2` and `claude-fable-5-2`. Each of them supports the Messages API feature called mid-conversation system messages.